A returned Google service account credential shows its `scope` and `subject` but has no `key`. A returned `bearer` credential lists each header's `name` with no `value`. A returned `basic` credential shows neither `username` nor `password`. The pattern has one cause: the omitted fields are the ones marked secret in `auth`, and the Claude Tag API drops them from any Bundle credential it sends back. That API is a beta for Claude Enterprise organizations only.